A release manager is preparing a go/no-go meeting and wants to see only the exploratory testing sessions tied to the upcoming release. Afterwards she would like to narrow the view to one colleague's work.

TestDino's `list_sessions` tool handles this kind of discovery. According to the testdino-sessions skill in the TestDino plugin (anthropics/claude-plugins-community), it discovers exploratory testing sessions by six criteria: state, status, session type, assignee, release or tags. Her first question uses the release criterion, and her second uses the assignee criterion.

State and status appear as two separate criteria in that list. If the `projectId` is not yet known, the skill has Claude call `health` first. Once a session of interest turns up, `get_session` is the tool for inspecting it in detail.